A team lead has had Claude adapt a plugin whose directory is called `coder` to his company's tools. Now that it is tailored, he half expects the finished file to carry a new, company-flavored name.

It will be `coder.plugin`. The cowork-plugin-customizer skill in Anthropic's knowledge-work-plugins repository tells Claude to use the original plugin directory name for the packaged `.plugin` file, and gives exactly this example: a `coder` directory becomes `coder.plugin`. The skill also says not to rename the plugin or its files during customization. Claude's work is limited to replacing placeholder values, the `~~`-prefixed template markers such as `~~Jira`, and updating content. The same rule covers directories and the plugin or skill name fields, so the lead gets the tailored plugin under its old name.